The Gadget Flow plugin for Claude, listed in the Claude marketplace, consists of one connector and four skills. The connector is named Gadgetflow and connects to thegadgetflow.com. The skills are compare-gadgets, filter-gadgets, find-gadgets and share-gadgets, which handle comparing, narrowing, finding and sharing Gadget Flow products respectively.